**Which Claude models work with OpenTelemetry tracing in the Anthropic SDK?**

*Model list? We run a mix of new and older ones.*

OpenTelemetry tracing with the Anthropic SDK, a stable feature that emits spans for SDK requests and tool runner tool uses, supports twenty models. Grouped by family, the model IDs are:

- Fable: `claude-fable-5-2`, `claude-fable-5-1`, `claude-fable-5`
- Mythos: `claude-mythos-5-2`, `claude-mythos-5-1`, `claude-mythos-5`, `claude-mythos-preview`
- Opus: `claude-opus-5-6`, `claude-opus-5-5`, `claude-opus-5`, `claude-opus-4-8`, `claude-opus-4-7`, `claude-opus-4-6`, `claude-opus-4-5-20251101`
- Sonnet: `claude-sonnet-5-6`, `claude-sonnet-5-5`, `claude-sonnet-5`, `claude-sonnet-4-6`
- Haiku: `claude-haiku-5-5`, `claude-haiku-4-5-20251001`

Two of the IDs carry a date suffix, `claude-opus-4-5-20251101` and `claude-haiku-4-5-20251001`. A mix such as `claude-opus-5-6` alongside `claude-sonnet-4-6` is covered, since both are on the supported list.